According to its own description, the synthesize-research skill in Anthropic's product-management plugin (GitHub repository anthropics/knowledge-work-plugins) fits three situations. The first is having a pile of interview notes, survey responses or support tickets to make sense of. The second is needing to extract themes and rank findings by frequency and impact. The third is wanting to turn raw feedback into roadmap recommendations.